**Q: 40 cases in my Claude Code plugin's eval suite. How do I run only some of them?**

`claude plugin eval` (Claude Code v2.1.269 or later) gives you two filters, and each one reads a field in the case's `prompt.md` frontmatter.

The `--case` flag takes globs that match the case's `name`. If you leave `name` out, it defaults to the name of the case directory. The report also keys on `name`, so that's the label under which you'll find the results.

The `--tag` flag filters on `tags`, a list of labels that defaults to `[]`. One matching tag is enough for a case to run, so the case below runs when you filter on either `smoke` or `git`.

```markdown
---
name: commit-message-basic
tags: [smoke, git]
---
Draft a commit message for these changes.
```